`web_search` and `web_fetch` are tools in the Claude Managed Agents toolset that always execute on Anthropic's servers. This holds for both environment types, `cloud` (Anthropic runs the container) and `self_hosted` (you run it). They are the exception to the rule that a self-hosted sandbox brings tool execution onto your infrastructure. In the agent toolset you can turn the two tools off, or limit their reach with `allowed_domains` or `blocked_domains`.